# Troubleshooting: the CloudFormation deploy for EFS storage fails

**Applies to:** Enterprise Frontier Safeguards (EFS, in beta), when you create a customer-owned Amazon S3 bucket with the CloudFormation command from the Claude Console's **Connect storage** dialog.

**It stops immediately and mentions `Fn::Select`.** The stack's name doesn't agree with the `RoleDigest` value. The failed attempt altered nothing, so run the command from the dialog precisely as displayed. There is one exception: if you were updating a stack that has another name, leave that stack as it is and contact your Anthropic account team.

**It fails some other way.** You have two routes to the cause. The dialog's **Create in AWS** step lists two read-only commands beneath the deploy command, and you can run those. Alternatively, open the stack in the AWS CloudFormation console and read its **Events** tab.

**The cause is a bucket name already taken.** Remove the failed stack, remove the storage destination that you connected in the Claude Console, and connect a fresh storage destination under a different bucket name.

**The cause remains unclear.** Pass all of the output to your Anthropic account team. Leave `--debug` off every command, because debug output can contain your AWS session token.

Copying the dialog's command without edits also matters after the deploy succeeds. The external ID and the role names have to be right, or the **Test setup** check can fail with "Anthropic could not assume the verify role". If the value you changed was the organization ID, running the dialog's command again is the fix, provided that your stack's name matches the one in that command.